**Briefing: the Better Stack plugin for Claude**

**What it is.** Better Stack has a plugin in the Claude plugin marketplace. Its listing describes it as "observability for AI agents" and names five areas under that heading: logs, metrics, dashboards, uptime and incidents. The address shown on the listing is mcp.betterstack.com.

**What it connects.** The plugin links Claude to two bodies of Better Stack data that belong to the user: Uptime data and Telemetry data. According to the listing, an agent with this connection can do four kinds of work:

1. Query logs and metrics.
2. Build dashboards.
3. Manage uptime monitors.
4. Respond to incidents.

The listing states that all four are done in natural language.

**Incident tools.** A tool is a named action that the plugin makes available to Claude. For incidents, the last of the four kinds of work, the listed tools include these:

- `acknowledge_incident`
- `create_incident`
- `create_incident_comment`
- `available_incident_escalation_policies`

Three of these names begin with a verb: one refers to acknowledging an incident, one to creating an incident and one to creating a comment on an incident. The fourth name, `available_incident_escalation_policies`, refers to the escalation policies that are available for an incident.

**Summary for a team.** A team that keeps its Uptime and Telemetry data in Better Stack can find the plugin in the Claude plugin marketplace, where the listing offers an "Add to Claude" link.